A new hire at a travel booking company works only on the search service, one folder deep inside a huge monorepo. Out of habit he launches Claude Code from the top of the repository, worried that starting lower would hide the company-wide notes.

Anthropic advises the opposite in its May 14, 2026 article "How Claude Code works in large codebases": initialize in the relevant subdirectory instead of the repo root. Its reasoning is that Claude works best when scoped to the part of the code that the task concerns. This can feel counterintuitive in monorepos, where tooling often assumes root access.

His worry is unfounded. Claude Code automatically walks up the directory tree and loads each CLAUDE.md context file along the path, so the root-level context still arrives. He can start from the search service folder.